`solver_heuristics.md` is a reference file in the math-olympiad plugin, a competition math solver with adversarial verification kept in Anthropic's `anthropics/claude-plugins-official` GitHub repository. Its title is "Solver Heuristics (Pólya + Olympiad Practice)". The file is written for solver subagents, and it collects the moves they should try when the direct approach to a competition problem stalls. Its path in the repository is `plugins/math-olympiad/skills/math-olympiad/references/solver_heuristics.md`.